A woman who runs an online shop for handmade ceramics notices that fewer visitors are arriving from Microsoft's search engine, Bing, and she has a long list of possible repairs with no sense of which to start on. Some pages may be missing from the search results altogether.

The Claude marketplace (claude.com/marketplace/plugins) lists a plugin for this kind of work, named Bing Webmaster Tools - Automations.app. Its listing describes three jobs. It analyzes Bing search performance. It diagnoses index and crawl issues, meaning problems with how the search engine reads pages and stores them for its results. It also prioritizes fixes in three areas: the sitemap (the file listing a site's pages), backlinks (links from other sites) and content.

For the shop owner, diagnosis addresses the missing pages, and prioritization addresses the question of which repair comes first.